Which tracing headers travel with an Anthropic SDK request is decided by the application's OpenTelemetry propagator, the object that writes context into headers. If it handles baggage as well as trace context, both reach the Claude API on every call. An application that wants trace context sent but baggage held back registers one propagator and no others. An application whose requests show no `traceparent` header needs to register that same one: the W3C trace context propagator.